Pennylane's connector for Claude serves accounting firms as well as the SMEs that use the Pennylane accounting and financial management platform. A user at an accounting firm is not confined to a single company: that user can work across every client company in their portfolio. The connector's general limits still hold for firm users, meaning read-only access bounded by each user's existing permissions.